**Q: Messy boards, piles of meeting notes. Can the monday CRM plugin for Claude help?**

Its Claude marketplace listing names three capabilities that fit. The monday CRM plugin can audit board health, it can clean up messy data in bulk, and it can turn meeting notes into deal updates. The first two address the state of your boards, and the third takes care of the notes by converting them into updates on deals. All three are driven in plain language. The listing describes the plugin as built on the official monday MCP connector and says each of its skills writes back into monday as a real update, doc, or dashboard.